A find-and-replace looks tempting to the maintainer of a ferry-timetable importer moving from the `anthropic` Python SDK 0.x to 1.x: rename the reply-shape argument everywhere and be done. That would alter calls that are already correct.

The argument is `output_format`, and the right edit depends on its value. A dict literal such as `{"type": "json_schema", ...}` has to move to `output_config={"format": {...}}`. A class name, for instance a Pydantic model given to the `parse()`, `stream()` or `tool_runner()` helpers, is the one form those helpers still accept, so that line stays untouched.

```python
# Dict value: before
client.beta.messages.create(..., output_format={"type": "json_schema", "schema": Sailing.model_json_schema()})
# Dict value: after
client.beta.messages.create(..., output_config={"format": {"type": "json_schema", "schema": Sailing.model_json_schema()}})

# Class value: same in 0.x and 1.x
client.messages.parse(..., output_format=Sailing)
```

Here `Sailing` is the importer's Pydantic model. Each call has to be read before it is edited.